Two searches through the prompt-engineering guides have turned up nothing for a developer at a hotel-booking company. A colleague told him that Anthropic posts the instructions Claude Fable 5.1 runs with in the Claude apps, and he wants to read them before tuning the tone of his concierge chat. He found a guide called "Prompting Claude Fable 5.1," but it is advice for long-horizon and agentic work, which is a different thing.

The page that he wants is filed with the Claude Platform release notes, in their system-prompts part. The path runs `release-notes`, then `system-prompts`, then the model's name:

https://platform.claude.com/docs/en/release-notes/system-prompts/claude-fable-5-1

There he finds the system prompt that Claude Fable 5.1 uses on claude.ai and the Claude apps. The final segment, `claude-fable-5-1`, is the same string as the model's Claude API ID.